When the charts and tables embedded in a slide deck need to be re-linked and refreshed, Claude for Financial Services assigns the job to the deck-refresh skill. Checking a presentation for errors and consistency is handled by ib-check-deck. A firm that wants a reusable PPT template skill, for instance to teach Claude its branded PowerPoint layouts, runs `/ppt-template`, the command for ppt-template-creator. Of these three skills in Anthropic's financial-analysis plugin, only ppt-template-creator has a slash command.